Kofi is the only developer at a nonprofit, and he writes Node.js. His Zoom server needs to authenticate, receive event notifications and make API calls. He would like to avoid wiring up each of those three pieces separately.

Rivet SDK is the option that matches. The `zoom-general` skill in the partner-built Zoom plugin for Claude, published in Anthropic's knowledge-work-plugins repository, describes it this way: "Rivet SDK is a Node.js framework that bundles Zoom auth handling, webhook receivers, and typed API wrappers."

Those three parts line up with Kofi's three needs: auth handling for authentication, webhook receivers for incoming events, and typed wrappers for the API calls. In the skill's "Choose Your Path" table, building server-side integrations with Rivet (auth + webhooks + APIs) goes to the `rivet-sdk` skill. Rivet is optional, and the plugin also supports a direct OAuth + REST implementation without it.